An internal version of Claude Tag hosted a long-running session that Sachin Malhotra dedicated to monitoring Anthropic's test selection service, and it went on for months. Whenever the service's listener, the component that records test results, got more than 50,000 jobs behind, Claude pinged him and resumed their conversation on next steps. Malhotra reported in September 2026 that in this session Claude often argued for an overhaul, but the team usually settled on another patch.